**`asyncio.gather` in programmatic tool calling**

`asyncio.gather(*expense_tasks)` is the Python call that Claude's generated code used to run tool calls in parallel in the Claude Cookbook tutorial on programmatic tool calling (PTC), dated November 24, 2025. PTC is the Claude API feature in which Claude's code calls tools from the code execution environment. The model was `claude-sonnet-4-6`, and it wrote:

```python
expense_tasks = [
    get_expenses({'employee_id': member['id'], 'quarter': 'Q3'})
    for member in team_members
]

expenses_results = await asyncio.gather(*expense_tasks)
```

The gathered `get_expenses` calls, one per team member, reached the client application together as multiple `tool_use` blocks in a single API response.